**Q: My teammate keeps tweaking our agent's prompt, and I need my Claude Managed Agents test sessions to stay on a config I know works. How do I lock that in Python?**

Give `agent` an object that names the version. Every update that changes an agent creates a new immutable version, numbered with sequential integers from 1, and a session can be pinned to one of them:

```python
session = client.beta.sessions.create(
    agent={"type": "agent", "id": agent.id, "version": agent.version},
    environment_id=environment_id,
)
```

`version` is an integer. Both `agents.create()` and `agents.update()` return it, so store the known-good number next to the agent ID and pass that stored value. Your teammate's later prompt edits produce higher versions, while sessions created with the pinned object keep using the one you chose.